A beta name with perfect spelling is not enough to guarantee that the Claude API accepts it. The value placed in the `anthropic-beta` header, which enables experimental features, must also name a beta that the calling organization has access to. Without that access, the API returns a `400` error, the same one that an invalid name produces. A rejection therefore doesn't prove that the string contains a typo: once the name has been checked against the feature's documentation, access is the remaining documented cause.